Which credential lets a script manage the keys that a team uses to call Claude? In a Claude Console organization, the Admin API covers that job, and a Console Admin API key can call it. The keys being managed are the ones the Claude Console shows on its **API keys** page under the plain label "API key". Their full name is Developer API key, a different kind from an Admin API key.